**Resource cost of moving files through Kubernetes sandboxes**

An additional 0.5 CPU and 128 MiB of memory in each sandbox pod's limits is the price of file copying on Kubernetes for a self-hosted Claude Managed Agents server. Copying places attached files under `/mnt/session/uploads` and lets clients download what an agent writes under `/mnt/session/outputs`, as part of the preview Files API. On Kubernetes, that work requires one more container per sandbox pod, built as the `cma-filesync` image, and the higher limits come from it.